An audiobook player for desktops sends listeners to the publisher's existing web login page, which offers a Claude login among its buttons. The result has to get back to the player safely.

Sign in with Claude (beta) allows this route if the login page acts as the app's OAuth server, as RFC 8252 describes:

1. The player sends its own `state` and code challenge.
2. The page passes the player only a single-use code, and only by redirecting to a registered URI that the player receives on the device. The page matches that URI exactly, except for a local URI's port.
3. The player checks `state` on return and redeems the code with its verifier.

If an HTTPS URI opens in a browser instead of the app, its server discards the code and redirects to an error page. Nobody may paste a callback URL or code into the player.